**Logs show our retry middleware burning all its attempts on one Compliance API 500 that never changes. How do we stop that?**

Check the `x-should-retry` response header. The Compliance API sets `x-should-retry: false` on a 500 when the failure is deterministic, meaning that every further attempt fails identically. Generic HTTP retry libraries that resend on any 5xx don't account for this, so add the condition yourself. In Python, where `response` is your HTTP client's response object:

```python
if response.status_code == 500 and response.headers.get("x-should-retry") == "false":
    retry = False
```

The Anthropic SDK honors the header automatically, so the extra check is for clients that use a generic retry layer. A 500 that lacks `x-should-retry: false` is transient and should still be retried with exponential backoff, from 1 second doubling up to 60 seconds.